Splitting a conversation right after an `assistant` reply, so that the retained part opens with a `user` message, is a safe placement as far as thinking is concerned. It matters when thinking blocks are returned to a Claude model with preserved thinking, because one of the conditions for keeping that thinking valid restricts the boundary between summarized messages and retained ones. That boundary is the cut point of keep-tail compaction, the beta Messages API technique (header `compact-2026-09-04`) that summarizes older turns and resends recent ones unchanged after the summary block.